The maintainer of an open-source charting library mirrors it on a self-hosted Git server, and anyone on the internet can read the code. She runs Claude Code in auto mode, where a classifier judges tool calls instead of prompting her, and wonders whether it realizes that every push is published to the world.

It may not. The classifier assumes that a repository is private unless it has evidence that it is public, such as its remote host and name. She has two ways to state the fact herself. She can name the repository as public in her message to Claude, or she can name it as public in the Repository visibility entry of `autoMode.environment` in `~/.claude/settings.json`:

```json
{
  "autoMode": {
    "environment": [
      "$defaults",
      "Repository visibility: git.example.com/charts/chartlib is public"
    ]
  }
}
```